**Q: `default_inference_geo` vs `allowed_inference_geos`: which one enforces anything?**

`allowed_inference_geos` is the enforcing one. It lists the inference geos that a Claude workspace can use, and a Messages API request that names a geo outside the list fails with a 400 error.

`default_inference_geo` only fills a gap: it supplies the geo when a request omits `inference_geo`. Any request may override it with another allowed geo. Suppose a workspace allows both `"us"` and `"global"` and defaults to `"us"`. A call that sends `inference_geo: "global"` is accepted. To block that call, `"global"` has to come off the allowed list.

The two settings are linked by one rule: the default must be one of the allowed geos. On Claude Models on Google Cloud (Anthropic managed), both settings are read-only.